Marcus runs the build pipeline for a team making a fitness app. Developers can sign in to tools on their laptops, but the jobs in GitHub Actions run with nobody at a keyboard. He wants code checked automatically in that pipeline and needs a way to authenticate there.

The Optibot Code Review plugin for Claude Code includes authentication management and CI/CD integration, CI/CD being the automated building, testing and deploying of code. It offers two routes. A person can log in interactively with OAuth, while headless environments such as GitHub Actions, where no one is present to sign in, use API keys. With an API key, Marcus can add automated code review to the deployment pipeline.

He gets the key by telling Claude "create an optibot API key for CI". His developers say "log in to optibot" for the interactive route.